**Worked example: Claude auto-connect for a helpdesk app**

Suppose an organization uses Claude and a helpdesk app whose connector supports Claude auto-connect, the feature that connects members to an app without a sign-in screen. This example traces the setup and the first use, as Anthropic describes the feature.

**Setup.** Two admin roles take part: one in Claude and one in the helpdesk app. The Claude admin opens the helpdesk connector and selects Claude as the identity source. The organization has no identity provider and no single sign-on (SSO) set up in Claude, and auto-connect needs neither there, although the helpdesk app's own requirements still apply. If this connector is among those with express admin setup, a single approval on the helpdesk app's screen is what it takes.

**First use.** A member has a helpdesk account under an email address that matches. The first time she uses the app after auto-connect is on, she is connected. She is shown neither a sign-in screen nor a consent step.

**The check Claude performs.** Claude looks only at whether she is a member of the organization. It does not check SSO, multi-factor authentication (MFA), or the helpdesk connector's own sign-in rules.

**A second app.** The organization later wants the same behavior for another supported connector. The helpdesk setting does not carry over, because auto-connect is turned on for each connector separately. An admin chooses Claude as the identity source again, and an admin in that second app is needed as well.